**I'd like to contribute to the Anthropic Python SDK but don't want another tool on my laptop. Plain pip should still work without uv, right?**

Yes. The anthropics/anthropic-sdk-python repository uses `uv` to manage dependencies, but its CONTRIBUTING.md also describes a standard `pip` setup for people who don't want to install it. There are three steps. First, make sure you have the Python version specified in the repository's `.python-version` file. Second, create a virtual environment in whatever way you like. Third, install the dependencies:

```sh
$ pip install -r requirements-dev.lock
```

Checking the Python version is on you with this route, whereas uv provisions the expected version automatically.